Saving a workspace with your bucket selected doesn't mean that the workspace is ready for production requests. Before moving real traffic over, an organization on Claude Models on Google Cloud (Anthropic managed) sends test requests to the new workspace, watches the bucket for incoming objects, and verifies on the Claude Console's Workspaces page which storage the workspace reports. Together these steps make up "Check your setup", the part that closes the setup process for Enterprise Frontier Safeguards (EFS), which is in beta.